**`.claude/agents/` in Claude Code**

`.claude/agents/` is where a project's subagents are defined for Claude Code. Each Markdown file with `name` and `description` frontmatter defines one subagent, which has its own system prompt, its own tool access and optionally its own model. When you or Claude invoke it, the subagent runs in its own context window. Subagents are useful for parallel work or isolated tasks.